An engineering manager at a retail company has to tell his director which new Claude features can be switched on, which settings need attention, and where his team can find instructions. He is checking whether an hour-long session would be worth a place on his calendar.

Anthropic's webinar "Claude Rearview Roadmap Review: November 2026," scheduled for November 19, 2026, announced topics that match those three questions. It was to cover which recent launches were ready to turn on, together with the admin settings that come with them. It was also to explain what changed across Claude apps, enterprise controls and the Claude Platform. For the work afterward, attendees were to learn where to find setup guides for everything covered. The Anthropic product team was billed to present the session live, from 1:00 to 2:00 PM PT.